The Wonda project, in which Wondr Health and Blank Metal built a Claude-powered AI coach for a weight management program, is divided into phases. Phase 1 was scoped to prove that the experience works before putting it in front of real participants. Phase 2 puts it in front of them through a beta rollout that measures retention and activation. Anthropic's case study describes the first phase as built, tested, and heading into that beta.